**Finding the slow part of a mixed MCP load test**

When a weighted mix of tool, resource and prompt calls shows high latency or errors, the top-level totals of the MCP Inspector summary describe the entire mix, and those totals are what thresholds are judged against. Per-step figures come separately. A `--load-scenario` run lists counts, rates, latencies and messages for each step on its own, preceded by that step's `name`, `method`, `target` and `weight`, in an array called `steps`.